An earnings update can go wrong numerically in several places: its figures can drift from what the company reported, a calculation can be off, a change in estimates can be miscomputed, the valuation math can contain an error, or a chart can disagree with the text describing it. Five checks cover these cases, and the match to reported results must be exact. They form the "Numerical Accuracy" part of the accuracy checklist in `best-practices.md`, a reference file of the earnings-analysis skill in the earnings-reviewer plugin of Anthropic's anthropics/financial-services repository.